Activity Feed is the part of the Compliance API on Claude Platform that works as an audit trail for Agent Skills. For as long as an organization keeps the Compliance API on, the feed records every creation and deletion of a Skill or a Skill version. Changes are covered whether they come from the Claude Console, a CLI sign-in, or a Developer API key. Recording is not retroactive: operations performed with the Compliance API off are never logged and cannot be recovered. Set it up first, then rely on the trail.